A manufacturer's agents call tool servers for parts inventory, and those servers should receive a signed token that identifies the agent. The developer configures most things through environment variables and can't find one that names the recipients. None exists: on a self-hosted Claude Managed Agents server, `agent_identity.direct.audiences` is file only.

The setting lists the receivers that can get an agent token. Every entry has two fields: `audience`, a URL, and `urls`, the URL prefixes of that receiver's MCP servers.

```yaml
agent_identity:
  direct:
    audiences:
      - audience: https://inventory.example.com
        urls:
          - https://inventory.example.com/mcp
```

Put it in the server's YAML settings, which are `compose.config.yaml` for Docker Compose or the `server.config` Helm value on Kubernetes, then restart the servers. Like any `agent_identity` setting, it turns agent identity on, so `agent_identity.issuer` and one signing key location are also needed.